Carlos installs solar panels and his calendar for next quarter looks thin. He needs new prospects, a way to bring back past customers, and some idea of whether his ads are worth the money.

Anthropic's Small Business plugin gives Claude two groups of eight skills for this kind of work. The Sales & leads skills are call-list, crm-autopilot, grow-pipeline, lead-finder, lead-triage, outreach-composer, reactivate and speed-to-lead. The Marketing skills are ad-manager, canva-creator, content-strategy, growth-pulse, marketing-monday, review-reputation, seo-ai-visibility and social-content-engine.

Carlos can reach them in plain English with requests such as "Find me customers," "Win back quiet customers" or "Is my marketing working?" Claude picks the right skill, and nothing is sent or posted without his approval.